### Query strings and paths in a web tool domain entry

*Tried `example.com/search?lang=en` in a Claude Managed Agents `web_search` allow-list and it bounced. I thought paths were supported?*

A path suffix is supported on `web_search`, but your entry contains `?`, which is forbidden. An entry with a path may not include spaces or any of `?`, `#`, `$`, `,`, `|`, `^`, `!`. A simple suffix passes:

```json
{
  "type": "web_search",
  "name": "web_search",
  "enabled": true,
  "allowed_domains": ["example.com/blog"]
}
```

Even so, prefer a plain hostname like `example.com`, because the search provider matches an entry with a path as a URL pattern. Don't copy such an entry to `web_fetch`, either: its `allowed_domains` and `blocked_domains` entries cannot carry a path at all.